A live preview in Claude Managed Agents can be left hanging: partial text has streamed in through `event_delta` events, but an error or an interrupt ends the turn, and the final buffered `agent.message` might not come. Waiting on that message alone would leave the preview open. The event that still arrives, and that tells the client to close previews not yet matched to a buffered message, is `span.model_request_end`.